openpyxl is the Python library used by the Claude Agent SDK Excel Demo, Anthropic's Electron spreadsheet sample for local development. The demo's Python examples sit in its `agent/` folder. Besides the Workout Tracker and the Budget Tracker, those examples cover custom spreadsheet generation with styling, borders and conditional formatting. Documentation for the library is at openpyxl.readthedocs.io.